"Your practice profile learns" is the closing note of the cold-start-interview skill in Anthropic's law-student plugin, part of the claude-for-legal repository. Its first point concerns unsatisfying results: "When a skill's output feels off, that's usually a position to tune." The position in question sits in the practice profile, the student's configuration file written during the setup interview. The note adds a promise to the student: "The output will tell you which one."